Every time a student submits an essay, a tutoring site's TypeScript backend calls `query(...)` from the Claude Agent SDK; an older Python worker does the same job with `async with ClaudeSDKClient(...)`. While moving to Claude Managed Agents (beta), the developer looks for whatever kicks off a run.

Both entry points have the same replacement: create a session, then exchange events with it. A session is the server-side conversation for a stored agent. In Python:

```python
session = client.beta.sessions.create(
    agent={"type": "agent", "id": agent.id, "version": agent.version},
    environment_id=environment.id,
)
```

The CLI form is `ant beta:sessions create`, and curl uses `POST /v1/sessions`. The essay is not passed in this call. It goes out afterward as a `user.message` event through `client.beta.sessions.events.send(...)`, and the feedback comes back as events read from `client.beta.sessions.events.stream(session.id)`.